# A Welcome Note to a New Teammate: How We Get Files to Claude

Hi Mara,

Before your first ticket, here is how our TypeScript services hand PDFs to Claude. We use the Files API, which is part of the Claude API. A file goes up a single time and receives an ID. From then on, a Messages API request names that ID as `file_id` in a content block, so the same PDF never has to be resent on each call.

Check your dependencies first. The Files API is out of beta, and that form of it needs `@anthropic-ai/sdk` 0.119.0 or later. You call it as `client.files` and send no beta header. If you come across `files-api-2025-04-14` in one of our older modules, that is the header from the beta period, and the module should be moved off it.

This is a whole working upload:

```typescript
import Anthropic, { toFile } from "@anthropic-ai/sdk";
import fs from "fs";

const client = new Anthropic();

const uploaded = await client.files.upload({
  file: await toFile(fs.createReadStream("report.pdf"), undefined, {
    type: "application/pdf",
  }),
});
```

Note the `await` in front of `toFile`, the `undefined` in its second position, and the `type` option in its third.

Two ceilings apply. No single file can be larger than 500 MB, and total storage stops at 1 TB. That second figure belongs to the organization, so your test uploads draw on the same allowance as everyone else's files.

One platform limit could catch you later. The Files API is not offered on Amazon Bedrock or on Google Vertex AI, so a service that reaches Claude through either of them cannot use this upload-once pattern.

See you at standup,
Devin